An MCP peer that sets up a connection-scoped session with an `initialize` handshake, or a server that initiates its own JSON-RPC requests, follows a Model Context Protocol revision older than 2026-07-28. Working with such a peer means identifying its era and falling back, and each transport binding has its own way of performing that detection. Revision 2026-07-28 treats this under backward compatibility.